`CLAUDE.md`, the instruction file you write for Claude to read in Claude Code, is the place to keep your project's dependency install command when you use worktrees. A worktree is a fresh checkout, and its dependencies are not installed. With the install command recorded in `CLAUDE.md`, Claude can run it in the new checkout, for example in a session started with `claude -w feature-auth`.